`"type": "continue"` marks a follow-up turn on a message thread, the Claude Messages API beta that briefly stores a conversation server-side. It is paired with `previous_message_id`, which takes the `id` of the previous response and so has a new value each turn. Send only the messages added since that response. Leave out `system` and `tools`, because the thread keeps the values from its create request. In this Python SDK call, `client` is an `anthropic.Anthropic()` instance and `first` is the create response:

```python
second = client.beta.messages.create(
    model="claude-opus-5-6",
    max_tokens=1024,
    messages=[{"role": "user", "content": "Which tools will I need?"}],
    thread={"type": "continue", "previous_message_id": first.id},
    betas=["message-threads-2026-08-12"],
)
```